`GET /v1/sessions/{id}/events/stream` is the streaming endpoint of a Claude Managed Agents session, where `{id}` is the session's ID. It delivers events as an SSE stream and is the primary way for a client to receive the agent's output in real time. The SDK method for streaming a session's events is `sessions.events.stream()`. A session is a single run of a pre-created agent: the client sends user messages and tool results in, and this stream carries events back out.